**The task stops at a sign-in screen**

A desktop agent that meets a sign-in form needs account details to continue, and supplying them has a cost: bad outcomes from prompt injection become more likely when Claude operates inside login-protected applications. Anthropic's "Mitigate jailbreaks and prompt injections" guidance should be reviewed before any credentials are shared. If you go ahead, the computer use tool on the Claude API takes them as part of the prompt, with the username and password enclosed in XML tags. `<robot_credentials>` is one suitable tag name.